**Briefing: The Webinar "Claude Corps: How to Become a Host Organization"**

**What it is.** Anthropic offers this webinar on demand for nonprofits interested in Claude Corps, its program that places AI-trained, early-career fellows in mission-driven organizations. The session walks through what hosting a fellow looks like.

**Scope.** The webinar covers what Anthropic and CodePath will provide to host organizations, what is asked of those organizations, and how to apply. It also includes an open Q&A for questions about hosting, projects and applications.

**Anthropic's reasons.** One part of the agenda addresses why Anthropic runs the program. It explains how Claude Corps fits into the company's broader commitment to extend the benefits of AI beyond the tech sector, and why Anthropic is partnering with CodePath and Social Finance to run it. In Anthropic's view, many nonprofits would like to do more with AI, yet some lack the resources or support to gain its benefits by themselves. Claude Corps is meant to amplify work that nonprofits already have under way and to equip the next generation of talent to put AI to work for the greater good.

**Support for hosts.** Another part goes through what a host receives. Along with fully funded fellows, the list includes an implementation grant of $10,000, licenses for Claude, API credits, dedicated office hours with Anthropic, and two convenings held in person.